Since `service_tier="auto"` lets a Claude Messages API request land on Priority Tier (legacy, existing commitments only) or fall back to other capacity, the outcome is known only from the response. It appears next to the token counts:

```json
{
  "usage": {
    "input_tokens": 410,
    "cache_creation_input_tokens": 0,
    "cache_read_input_tokens": 0,
    "output_tokens": 585,
    "service_tier": "priority"
  }
}
```

The last entry, `usage.service_tier`, is the assigned tier. A Python SDK program that calls `client.messages.create(model="claude-opus-4-8", max_tokens=1024, messages=[...], service_tier="auto")` and stores the result in `message` reads it as `message.usage.service_tier`.